An administrator at a design consultancy is about to block the very model her staff get when they leave Claude Code on Default. She wants to know where those sessions will land.

The managed settings `deniedModels` and `availableModelsMatch` (Claude Code v2.1.283 or later) also apply to the Default option. If either blocks the default model and she doesn't enforce an allowlist with `enforceAvailableModels`, Claude Code steps down in this order:

1. An unblocked version of the same model family
2. A permitted model in a lower-cost family: Sonnet, then Haiku
3. The first `availableModels` entry that names a permitted model

Should no step find a model, a session on Default refuses to start, with an error naming the key to fix. An `"exact"` list affects Default only when the managed `availableModels` list names at least one model or family.